On Claude Haiku 5.5, the compaction trigger can serve as a price control. Compaction at a token threshold on the Messages API summarizes a conversation once its prompt reaches the trigger, and a trigger far enough below 100,000 tokens keeps requests at the prices for prompts up to 100,000 tokens. Anthropic tested this on October 21, 2026, adding 10,000 tokens of filler with every user turn. At a trigger of 90,000, the largest prompt held 97,269 tokens, and a 45-request session cost $0.082 USD instead of the $0.272 USD measured at the default trigger of 150,000.